Can an Admin API key list a tenant's users and groups, or fetch chats and session transcripts, through the Compliance API? It cannot. The directory endpoints (organizations, users, roles, and groups) and the content endpoints (chats, files, projects, project attachments, and sessions) are among the endpoints with the stricter rule. Outside the Activity Feed, the Safety Case endpoints, and reading a flagged message, each `/v1/compliance/*` endpoint demands a Compliance Access Key that has the scope relevant to it.